Before rewriting a forced tool call for Claude Opus 5.5, which returns a 400 for `tool_choice` types `any` and `tool`, a developer should ask why the call was forced. A `send_email` tool that performs an action needs to be called, so the Claude API request moves to `tool_choice` `{"type": "auto"}`, the prompt tells Claude to use the tool, and the code retries if no call appears. A tool whose arguments were simply read as JSON, say fields from an invoice, was never about calling anything. That case moves to structured outputs, set with `output_config.format`.